A CI tool that drafts release notes runs brief jobs on VMs, authenticating to the Claude API with Idira Secure Workload Access (SWA). Its developer wants the credentials that Anthropic hands back to be short-lived, and is searching the client code for a setting.

The setting lives on the federation rule. In Workload Identity Federation, the workload exchanges a JWT-SVID (SWA's short-lived identity JWT) for an Anthropic access token, and `token_lifetime_seconds` limits how long that access token lasts. This rule uses 600 seconds:

```json
{
  "name": "swa-prod-my-service-account",
  "issuer_id": "fdis_...",
  "match": {
    "subject_prefix": "spiffe://prod.example.com/k8s-nodegroup/ns/my-namespace/sa/my-service-account",
    "audience": "https://api.anthropic.com"
  },
  "target": {
    "type": "service_account",
    "service_account_id": "svac_..."
  },
  "workspace_id": "wrkspc_...",
  "oauth_scope": "workspace:developer",
  "token_lifetime_seconds": 600
}
```

A separate setting, the SWA trust domain's `jwt.token_ttl`, governs the JWT-SVID. It should be `3600` seconds or less, since Anthropic rejects longer-lived JWT-SVIDs by default.